**Q: I figured the Claude Cookbooks' race.jsonl run cut slow attempts off at 60 seconds, so nothing in the file should be longer than that. True?**

No. The `race.jsonl` run in the Claude Cookbooks latency optimization results had no time limit, and 49 attempts ran past the notebook's 60-second `TIME_LIMIT`. All 49 were on Haiku 5.5 at `high` effort, and the file keeps them as they ran.

The limit is applied when the data is read. The notebook reads the file with `stop=TIME_LIMIT`, which scores each of those attempts as the notebook's `run_task()` would have left it: stopped at 60 seconds with nothing recorded, and therefore wrong.